**The hash recorded when a file was uploaded**

A hash recorded at upload time can be read from the Claude Compliance API without downloading the file. It is an MD5 written in lowercase hex, and it covers the file's preferred downloadable variant. A file with no stored hash available gets null in its place. The field is `md5`, part of the Get file metadata response from `GET /v1/compliance/apps/chats/files/{claude_file_id}`. The `Content-MD5` header of the sibling `/content` endpoint overrides it in a disagreement.